**Getting structured analysis from Claude inside an email listener**

Some emails need more complex analysis than a string match. In the email-agent demo of anthropics/claude-agent-sdk-demos, a listener (a TypeScript script triggered by an event) can put the email content into a prompt, describe the answer's shape as an object schema with `properties` and `required`, and pick `"opus"`, `"sonnet"` or `"haiku"` as the model:

```typescript
const result = await context.callAgent<ResultType>({
  prompt: "Your prompt here with email content",
  schema: { type: "object", properties: { field: { type: "string" } }, required: ["field"] },
  model: "sonnet"
});
```

The method that makes this Claude call in the Claude Agent SDK demo is `context.callAgent<T>(options)`.